`plugin_installation_setting_deleted` is the `type` of the object that the Claude Enterprise Plugins API returns after removing an installation setting from an organization-owned plugin. The object has no `id`. It carries the setting's composite key, `plugin_id` and `target`, in its place. For the organization-wide setting, `target` is `{"type": "organization"}`. For a group, the response looks like this:

```json
{
  "type": "plugin_installation_setting_deleted",
  "plugin_id": "plugin_01Hq3vX8kZcN2mB7pR4tY9wL",
  "target": { "type": "rbac_group", "rbac_group_id": "rbac_group_01F3xQqQzXyWvUtSrQpOnMlK" }
}
```